**Q: I'm pretty new to the terminal. While adding `~/.local/bin` to my PATH for Claude Code, I got `zsh: permission denied: /Users/you/.zshrc`. What is it complaining about?**

Your account can't write to your shell configuration file, so the PATH change can't be saved there. Bash users see the equivalent message, `bash: /home/you/.bashrc: Permission denied`.

Start by finding out who owns the file. Run the following, replacing `~/.zshrc` with whichever file your error names:

```bash
ls -l ~/.zshrc
```

The third field in the output is the owner. That value tells you which fix applies: if it is another user such as `root`, you need to take ownership of the file, and if it is you, the file is read-only and needs to be made writable.